A litigator must show, element by element, whether a rival's device infringes her client's patent. She would accept machine help only if she can trace every conclusion back to the document it came from.

Charts, Solve Intelligence's litigation tool, is designed for that. It builds claim charts, the tables that map each element of a patent claim against earlier inventions or products, for invalidity, infringement and freedom-to-operate work. The references can come from the attorney's uploads or from Claude finding them. Anthropic's case study says a first-pass chart comes back in minutes either way. Each conclusion links to its source through a clickable citation, which lets the litigator check the reasoning rather than redo it.